**The contractor who can't reach the model**

A solar-panel installer's quoting tool uses Claude through the company's cloud platform account. A contractor joins to extend the tool and cannot call Claude. The team lead starts looking for a Claude member list to add him to.

She should look at the cloud account. When Claude is used on a cloud platform, that account's access controls determine who can use Claude. One example of such controls is identity and access management (IAM), the cloud's system for deciding who may do what.

The fix is to have whoever administers the cloud account grant the contractor access there, and to remove it there when the contract ends. The specifics depend on the platform, and the Claude API overview lists each platform's page under "Claude API versus cloud platforms."